Natalia Wiśniewska runs operations for a small furniture importer, and her team tracks every shipment and customer order in monday.com. She has started using Claude Cowork for drafting and planning, and she wants it to see the same boards her team works from. Her first question is whether an official connection exists for this.

It does. The monday.com plugin is the official monday.com plugin for Claude Cowork, and it is listed in the Claude plugin marketplace. Natalia can find the listing at claude.com/marketplace/plugins/monday-com, where it describes itself as "The official monday.com plugin for Claude Cowork." That page also lists what the plugin manages, such as boards, items, docs and forms, and gives sample requests she can adapt to her shipping boards.